Two weeks after a preliminary report on a conflict-of-interest complaint, a hotel group's counsel has logged two more interviews and a batch of invoices. She cannot remember which parts of the report they touch.

When a memo already exists, the internal-investigation skill in the employment-legal plugin of Anthropic's claude-for-legal repository tells Claude to read both the memo and the investigation log. Claude is to identify entries added since the last draft by comparing each entry's `date_logged` with the memo's last-updated date.

It then reports what changed: the number of new entries, new issues, new conflicts and resolved gaps. The report also lists the sections that need updating, namely which issues in the factual findings are affected, any new credibility-relevant entries, any conclusions that should be revisited, and how many new chronology entries belong in Appendix A.